During a code review on a crossword-clue generator, two engineers disagree about a Claude model name for Amazon Bedrock. One points to Anthropic's table of prefixes, which says "No" for that combination. The other has an AWS page open that lists it.

Both can be reading correctly. The name is an inference profile ID, made of a routing prefix such as `eu`, a period and the base model ID. AWS adds prefixes over a model's life, so Anthropic's table can differ from AWS's Anthropic model cards. The cards list each model's inference profile IDs along with the regions where each one works, so they also show whether the ID is usable from the generator's region.

The AWS CLI prints the IDs callable from a given region, with `us-west-2` replaced as needed:

```bash
aws bedrock list-inference-profiles --region us-west-2
```